Claude Platform's advisor tool brings a second model into a generation. The executor model, the faster of the two, produces the output. Partway through, it can consult the advisor model, which is the more capable one. What the executor gets from that consultation is a plan or a course correction, and the consultation takes place mid-generation, while the executor is still at work.